A finished run of the **Continue with Claude** test leaves a connector added in Claude, a new account in your product, and a logged-in session. All three should go: take the connector out of Claude, delete the test-created product account, and end the session by logging out. These actions form the cleanup step that closes the test procedure for sign-up from your connector (beta).